A release coordinator exports a spreadsheet of licenses from the package manager, sees "MIT" down most of the column, and asks whether that settles things. Under the `oss-review` skill in the ip-legal plugin of Anthropic's claude-for-legal repository, it does not. For every package, Claude is told to read the actual license text, not just the metadata.

The skill gives two reasons. LICENSE files can be wrong: the file may say MIT while the headers in the source files say GPL, or the README may claim Apache when no license file exists at all. And package manager metadata, the kind of label that filled the coordinator's spreadsheet, can be stale. When the license file and headers conflict, or the license file is missing, the skill puts the package in its "other / custom / unknown" bucket, which is not treated as permissive by default.